A freelance translator named Dimitri uses Claude daily and wondered whether an official could simply email Anthropic and ask for his account details. A friend had told him companies usually comply with any polite government request.

That is not how Anthropic handles it. Under its policy for government requests, Anthropic does not disclose information about customers or end users of its services unless the request comes through valid legal process, such as a validly issued subpoena or warrant. An informal ask does not meet that standard. There is one stated exception: if Anthropic believes there is an emergency that may result in imminent physical harm or death, and that providing the information without delay may avert that emergency, it will make an exception. Outside that situation, a government seeking Dimitri's information needs valid legal process.